Where does the code say that this thing is a PDF? A contractor asks that while wiring a ski resort's staff handbook into a Rust chat assistant backed by Claude. He expected an extra argument on the call that sends the file and found only one parameter.

With the Files API in the Anthropic Rust SDK, the media type belongs to the `Upload` value, the object that describes the file being sent. It is set by chaining `.content_type(...)` onto that value before the upload happens. For a PDF the string is `application/pdf`:

```rust
use anthropic::Upload;

let upload = Upload::from_path("handbook.pdf").await?.content_type("application/pdf");
let file = client.files().upload(upload).await?;
```

The order matters when reading the first line: `from_path` is awaited, and `.content_type(...)` is applied to the resulting `Upload`. An upload built in memory with `Upload::from_bytes` takes the same call.